Beatriz manages events for a museum. She browsed Claude's ready-made packages for sales, finance, and marketing, and none covers exhibition planning. Her workaround is a long document of instructions that she pastes into each conversation.

She can build her own Claude plugin, a single package of skills, connectors, and sub-agents. Anthropic provides a plugin for exactly this job, called Plugin Create, which walks a user through building a custom plugin from scratch.

A blank start isn't the only option. Beatriz can also take any Anthropic-built template and modify it to suit her work; the full collection of Anthropic-built plugins is on GitHub. If she wants details on plugin structure and formatting, the Plugins reference in the Claude Code docs covers them. Plugins are available on all plans.